**We already automate our releases with Expo workflows. My understanding is that Claude's Expo connector can write and run those too, and doesn't just watch them. Correct?**

Correct. The Expo connector on the Claude marketplace has a CI/CD workflows feature, where CI/CD stands for continuous integration and continuous delivery or deployment. With it, the agent can create, validate, run and monitor Expo workflows and job logs. Monitoring is one of four listed actions, alongside creating, validating and running. An agent could create a workflow, validate it, run it, and then follow the job logs to see how the run went.